"No silent supplement" is a rule in brief-section-drafter, a skill in the litigation-legal plugin of Anthropic's claude-for-legal repository. It covers the case where the configured legal research tool (Westlaw, CourtListener, Trellis, Descrybe, or a firm platform) returns few or no results for an authority the draft needs. Claude is told to report what was found and stop, and not to fill the gap from web search or model knowledge without asking. The skill explains that a partner decides whether to accept lower-confidence sources and that the skill does not make that decision for them.